**Q: What's actually in the Node/TypeScript guide that comes with Anthropic's mcp-builder skill?**

It collects Node/TypeScript-specific best practices and examples for implementing MCP (Model Context Protocol) servers with the MCP TypeScript SDK. The guide, stored at `skills/mcp-builder/reference/node_mcp_server.md` in the anthropics/skills repository, lists six areas of coverage: project structure, server setup, tool registration patterns, input validation with Zod (the schema library it uses to check inputs at runtime), error handling, and complete working examples. Keep its scope in mind: it is written for v1 of the SDK (`@modelcontextprotocol/sdk`) and is meant only for projects that already depend on that version. New servers are directed to the v2 guide.